**Runbook: backing out a bad agent change in Claude Managed Agents**

This runbook applies when a recent edit to a production agent (the stored, versioned object holding model, system prompt, tools, MCP servers and skills) has made new sessions behave worse.

1. **Find the agent.** `GET /v1/agents` lists agents, and `GET /v1/agents/{id}` returns one, including its current `version`.

2. **Check how sessions are launched.** In the Python SDK, a bare ID picks up whatever version is latest, which is now the bad one:

```python
session = client.beta.sessions.create(
    agent=agent.id,
    environment_id=environment_id,
)
```

3. **Pin new sessions to the last good version.** The object form takes an integer version:

```python
session = client.beta.sessions.create(
    agent={"type": "agent", "id": agent.id, "version": last_good_version},
    environment_id=environment_id,
)
```

4. **Repair the agent.** Send the corrected fields with `POST /v1/agents/{id}`, the same path used for reading it. `POST /v1/agents`, without an ID, creates a separate agent and is not needed for a fix to the same persona.

5. **Leave the archive endpoint alone.** `POST /v1/agents/{id}/archive` is not a pause button. Agents have no delete operation, so archived is their final state, and no unarchive call exists. An archived agent becomes read-only, which rules out step 4, and new sessions cannot reference it, which rules out step 3. Sessions already in progress continue to run, so the damage shows only when the next session is requested. The same reasoning excludes production agents from routine cleanup jobs.